`stream: true` is not allowed together with `max_tokens: 0` on the Claude API, and a request that sets both receives an `invalid_request_error`. Since `max_tokens: 0` is how a prompt cache pre-warm is sent, pre-warms cannot be streamed. Without streaming, the pre-warm runs prefill, writes the cache at the `cache_control` breakpoint, and returns immediately with `content: []`, `stop_reason: "max_tokens"` and a populated `usage` block.